**Personal preferences and project instructions versus skills**

Personal preferences and project instructions are where to put directions that Claude should follow in every conversation. A custom skill is a poor home for them. A skill is a folder with a `SKILL.md` file that loads only when a task matches the skill's description, so its instructions are absent from conversations where nothing matches. Keep skills for specific recurring tasks, such as a report format or a review checklist.